Dmitri, a QA engineer, ran an example checker on a colleague's Claude Code slash command and got an error about the model setting, while the tool permissions line passed without scrutiny. He wants to know how strict each check is.

The checker is `validate-frontmatter.sh`, from `testing-strategies.md` in the command-development skill of the plugin-dev plugin (Anthropic's claude-plugins-official repository). For the `model` field in the YAML frontmatter, this script accepts `sonnet`, `opus` or `haiku` and exits with an error otherwise:

```bash
if ! echo "sonnet opus haiku" | grep -qw "$MODEL"; then
  echo "ERROR: Invalid model '$MODEL' (must be sonnet, opus, or haiku)"
  exit 1
fi
```

For `allowed-tools`, the script only confirms that the field exists and prints "✓ allowed-tools field present". A comment there reads "Could add more sophisticated validation here", so Dmitri shouldn't treat that pass as a check of the field's contents.